**Decision Guide: What to Do If You Depended on Claude Opus 4.1**

Anthropic's announcement of Aug 5, 2026 declared Claude Opus 4.1 retired. The questions below sort out which step applies to you.

**1. Does your application call `claude-opus-4-1-20250805` on the Claude API?**

This string is the model ID of Claude Opus 4.1, meaning the identifier by which a request selects that model. If your application still uses it, expect an error, because that is what the Claude API now returns for requests to this ID. Continue to question 2.

**2. Do you need your application to keep working?**

If so, replace the model ID. Anthropic's wording was: "Any application still calling it needs a different model ID, and we recommend Claude Opus 5." The sentence has two parts. Moving to another model ID is necessary for any application that still calls the retired model. Choosing Claude Opus 5 as the new model was Anthropic's recommendation at the time of the announcement.

**3. Are you a researcher who wants to keep using Claude Opus 4.1 itself?**

In that case, the relevant channel is Anthropic's External Researcher Access Program. Through this program, researchers can submit a request for ongoing access to the retired model.

**Summary by situation**

| Situation | Step |
|---|---|
| An application gets an error from `claude-opus-4-1-20250805` on the Claude API | Switch to a different model ID |
| A developer is choosing the replacement model | Consider Claude Opus 5, which Anthropic recommended on Aug 5, 2026 |
| A researcher wants continued access to Claude Opus 4.1 | Request it through the External Researcher Access Program |